`https://cma.example.com/` and `https://cma.example.com` stand for the two values added to the terminal-login application so that the console of a self-hosted Claude Managed Agents server can sign people in. That application is the one registered in your identity provider for developer logins from a terminal. The first value, your server's HTTPS address with a trailing slash, becomes a second redirect URI. The second is the origin, allowed for cross-origin (CORS) requests.